An engineer on a warehouse inventory assistant wants to be alerted when the code breaks prompt reuse between turns, without being paged when there was simply nothing to compare. Cache diagnostics on the Claude API makes that split possible. It compares a request with the previous one and can return `cache_miss_reason`, a discriminated union: an object whose `type` field says which of six variants it is.

Four types name the first point of divergence: `model_changed`, `system_changed`, `tools_changed` and `messages_changed`. The other two, `previous_message_not_found` and `unavailable`, mean that no comparison was produced. In Python, given a non-null `cache_miss_reason` on `response`:

```python
reason = response.diagnostics.cache_miss_reason
if reason.type in ("model_changed", "system_changed",
                   "tools_changed", "messages_changed"):
    print("Request diverged at:", reason.type)
else:
    print("No comparison:", reason.type)
```

Only the first group pinpoints which part of the request to fix.